**Q: Voice vs. tone in the Brand Voice plugin. What's the difference, and what actually gets adjusted?**

The guideline template in Tribe AI's Brand Voice plugin for Claude Cowork puts it this way: "Voice is constant. Tone flexes by context." Voice is the fixed brand identity. Tone is what moves, and the template's Tone-by-Context Matrix adjusts it along three dimensions: formality, energy and technical depth. The matrix has a row for each of eight contexts:

1. Cold outreach
2. Discovery calls
3. Demo / presentation
4. Enterprise proposal
5. Follow-up email
6. Social media
7. Customer success
8. Internal comms

Every row gives a level for the three dimensions and a short key principle.